The scopes reference of the team-chat skill, in the partner-built Zoom plugin for Claude (anthropics/knowledge-work-plugins on GitHub), closes with one pitfall: "After adding scopes in Marketplace, users often need to reauthorize to grant them." Scopes are the permissions that a Zoom app is granted. Adding one in Marketplace is therefore often not enough by itself, since users may still have to authorize the app again before the new scope is granted.